Deciding which marketplaces may surface plugin install suggestions in Claude Code's `/plugin` is up to an organization, because the key for it, `pluginSuggestionMarketplaces`, is limited to organization-deployed managed settings. The answers entered in a plugin's configuration dialog are kept under another key, `pluginConfigs`, which is allowed in two places: the user file `~/.claude/settings.json` and managed settings.